The UKG Anywhere plugin for Claude ships with four skills, each with a display name and an identifier. UKG Directory is `ukg-directory-skill`, Time Off & Accruals is `time-off-skill`, Employee Pay Statement is `employee-pay-statement-skill`, and Search Documents is `search-documents-skill`. Between them, they cover employee and org chart lookups, leave balances and requests, pay details, and answers drawn from company policies and published documents.